Which models can return a very long document from one batch request? A developer at an exam-preparation company needs the answer, since her pipeline drafts entire practice workbooks and routes jobs among several Claude models.

On the Message Batches API, the `output-300k-2026-03-24` beta header raises the limit to 300k output tokens. Nine models are listed as supporting it:

- **Opus:** Claude Opus 5.5, Claude Opus 5, Claude Opus 4.8, Claude Opus 4.7, Claude Opus 4.6
- **Sonnet:** Claude Sonnet 5.5, Claude Sonnet 5, Claude Sonnet 4.6
- **Haiku:** Claude Haiku 5.5

She turns those names into an allowlist for long workbook jobs. Claude Opus 5.6, Claude Sonnet 5.6 and Claude Fable 5.2 do not appear among the nine, so her router does not assume support for them. The feature is in beta and applies to batches, not to the synchronous Messages API.